`/alts-brief` and `/estate-and-tax-brief` are skills in Anthropic's Claude for Financial Advisors plugin. `/alts-brief` gives a meeting-ready read on a household's alternative investments, sized against the liquid book. `/estate-and-tax-brief` cross-checks the estate plan against actual account titling and beneficiaries and performs a prior-year tax look-back. Creating CRM follow-up tasks is an optional part of the second skill.